A tabletop role-playing narrator replaces every tenth exchange and those before it with a short recap. The developer notices cache misses and first blames the new messages that players keep adding.

New messages are not the cause. Cache diagnostics on the Claude API reports `messages_changed` when the model, system prompt and tools all match but an earlier entry in `messages` was altered, reordered or removed. Appending does not trigger it. Swapping old turns for a recap does, as does any truncated or edited history, or assistant turns and `tool_result` blocks that are re-serialized differently on resend.

Keeping the cache means treating history as append-only and echoing assistant `content` and tool results back verbatim. In Python, the reply goes back untouched:

```python
messages.append({"role": "assistant", "content": response.content})
```

Passing `response.id` as the next `diagnostics.previous_message_id` verifies the result.